`/pre-meeting`, the skill in Anthropic's Claude for Financial Advisors plugin that assembles a client review prep document, includes two cautions about the file it writes. If the document or any excerpt will be shared with the client, Claude is told to recommend running those excerpts through `/compliance` first. The file also carries client data, so it is meant to hold what the meeting in question needs and nothing more.